**Worked example: a price change, from request to apply**

Suppose an operator asks the merchant agent from anthropics/commerce-agents, hosted on the Managed Agents API (beta), to lower a listing's price. The back office sits behind an MCP server that the business hosts, which the agent reaches over HTTPS with a vault credential. The agent sees only what that server returns per call.

1. The portal posts the request as a `user.message`.
2. A read such as `get_pricing_context` runs without confirmation, as all reads do.
3. `stage_price_update` also runs unconfirmed, because staging records a proposal and changes nothing live. Provenance and guardrail checks run on the stage.
4. A `present_change_preview` call arrives as `agent.custom_tool_use`. The portal validates it against `merchant_agent/tools/presentation.py`, fills in the change diff by id from its own systems following `merchant_agent/enrichment.py`, renders the card, and replies with `user.custom_tool_result`. Without that reply the session waits.
5. `apply_change` is an `always_ask` tool, so the session emits `session.status_idle` with `stop_reason: requires_action`. The portal checks the tool name first, since `save_memory` pauses identically.
6. The operator answers on the preview card, the portal sends that answer as `user.tool_confirmation`, and the server applies the change when it arrives. The provenance and guardrail checks run again on the apply.

The pause in step 5 is the approval surface on this path. For that reason the server's `default_config` sets `require_host_approval=False`. A config passed to `build_server` must set it as well, or step 6 never completes and every apply is held. To drop a proposal instead, `discard_change` runs without confirmation.